**Briefing: how the cease-desist skill guards against overreach**

A cease-and-desist letter (C&D) can harm the party who sends it. The cease-desist skill in the ip-legal plugin, published in Anthropic's claude-for-legal GitHub repository, addresses that risk during drafting and again just before delivery.

Two drafting rules apply at the first stage. "Specificity over adjectives" asks for dates, URLs, registration numbers and samples, because the skill regards adjectives as "a draftsperson's tell that the facts are thin." The second rule bars overbroad assertions. Where a mark's registration is in one class and the accused use falls in another, the letter should acknowledge the gap and not pretend that the registration reaches both. The stated reason is that overbroad C&Ds are evidence of bad faith and can support §43(a)(1)(B) or Rule 11 exposure.

The same concern returns in the pre-delivery gate, a notice shown to the user before the draft. It labels the text a draft for attorney review and lists §43(a)(1)(B) claims, Rule 11 sanctions and attorneys' fees under the Lanham Act / Copyright Act as ways that overbroad or bad-faith assertions can be used against the sender. It also warns that a letter can prompt a declaratory judgment action where the recipient chooses, possibly a hostile forum if the recipient is well funded, and that it opens a dispute that may not settle cheaply.

The user is then asked to confirm that the demand is proportionate, that a reasonable practitioner would make the claim on these facts, and that the rights are valid, either pulled from the register or solidly common law with evidence of acquired distinctiveness. The remaining two confirmations are approval by whoever has authority to start a fight and completion of the mandatory Step 5.5 counterparty diligence.